**Random thought: lots of companies probably send Claude the same popular system prompt. Could another company's request hit the cache entry I wrote?**

No. In Claude API prompt caching, caches are never shared across organizations, even when two organizations send identical prompts. On some platforms the separation goes further, and caches are also isolated between workspaces inside a single organization.

Within those boundaries, access depends on the cache key. The key is a cryptographic hash of the prompt up to the cache control point, meaning the place marked by `cache_control`. Only a request whose prompt is identical up to that point can access that specific cache. An identical prefix is therefore necessary for a hit, but it never lets a request reach into another organization's cache.